# Decision Guide: What to Write for Each Prospect

The outreach-composer skill in Anthropic's Small Business plugin has Claude treat prospects differently depending on what is known about each one. These questions follow the rules in the skill's gotchas file.

**Does the contact have an email address?**
If there is a phone number and no email address, Claude is told not to draft an email, because it could never be sent. The owner gets two choices instead. One is a call script that keeps the same opener and the same reason for reaching out, written to be spoken. The other is sending the contact back to lead-finder to look for an address first.

**Could an address be guessed to fill the gap?**
No. The skill says never to guess one to make the batch look complete, since inventing or pattern-guessing an address is how a sending domain gets flagged.

**Is an existing address verified or inferred?**
An inferred address is pattern-guessed and unconfirmed. Sending to such addresses at volume is named the most damaging failure on the gotchas list. Bounces at volume get the domain flagged, the owner's real customer email suffers for months, and the owner has no way to see it coming. Claude should flag these contacts and recommend confirming them before the owner approves a send.

**Does the company have a trigger?**
A trigger is the company-specific fact that gives a reason to write. If one exists, the message opens with it, which means a list of twelve prospects yields twelve different first lines. If none exists, the message is shorter and honestly cold.

**Would a template cover the gap?**
The skill rejects merge fields such as `{{first_name}}`, `{{company}}` and `{{industry}}`. Recipients spot a template instantly, and the file says calling such a message personalized "is worse than sending it plain."